**Q: Some of our members have email addresses on a second domain. How do I get their email-link sign-ins into the Compliance API Activity Feed?**

Verify that domain. Since November 13, 2026, the Activity Feed records activities that belong to a member's account only when the member's email address is on a domain that your parent organization has verified. Sign-ins by email link or social login, sign-outs, and account deletions all fall in this group. To record them for members on other domains, those domains need verification too.

Verifying a domain can affect SSO, so review that effect on your sign-in setup before you verify.